Marcus administers build servers and works in Claude Code entirely from the keyboard. When a dialog shows several pages along its top edge, he wants to know which keys move between them and why those keys seem to depend on where he is in the dialog.

Tab switching belongs to the `Tabs` keybinding context, which covers tab navigation components. `tabs:next` moves to the next tab and defaults to Tab and Right. `tabs:previous` moves to the previous tab and defaults to Shift+Tab and Left.

These actions switch tabs while the tab row has focus. Some dialogs, such as `/help` and `/sandbox`, also accept the tab-switching keys from inside the tab's content, so Marcus can change tabs there without leaving the content. In other dialogs he moves focus to the tab row first, using `Up` and `Down`, which shift focus between the row and the content.